Before switching on a company-wide app connection, the operations manager of an events agency wants to explain to colleagues what Claude passes to the app and what it verifies. She assumes the app's own two-step login prompt will still be checked.

With Claude-issued auth, a beta option of Enterprise-managed auth on Claude's Team and Enterprise plans, that assumption is wrong. Claude signs the sign-in for current members of the organization and checks organization membership only. It does not check single sign-on (SSO), multi-factor authentication (MFA) or the connector's own sign-in rules. At the admin's instruction, Anthropic sends each member's email address and a unique identifier to the connector, which a third party operates under its own terms. Enforcing SSO for the Claude organization is still recommended, even though this option doesn't need it.